# What Claude Motion Is and How It Builds an Animation

Claude Motion is a Claude feature, in beta on Team and Enterprise plans, that converts material a person already has into a short animation. Typical results include an explainer for a company all-hands, an animated chart for a board deck, and a product walkthrough for onboarding new customers.

## Animation as code

Each animation is an artifact, a piece of work Claude produces, and it is made from the Motion template. Claude reads the prompt and writes code that sets the animation's elements in motion: its text, charts, shapes, and images. When it runs, the result plays like a short video, but what lies underneath is code.

Two consequences follow from this design.

**No realistic footage.** There is no video generation model behind Claude Motion. It therefore does not produce lifelike scenes or realistic people. Its material is words, data, shapes, and pictures that move.

**Precise changes.** Since the animation exists as code, a single detail can be altered on its own. A person can replace a word, correct a number, or adjust the timing, and everything else in the animation remains exactly as before.

## An illustration

Suppose a finance lead has an animated revenue chart for a board deck and learns that one quarterly figure was wrong. The lead can have that one number corrected, and the other figures, the labels, and the pacing carry over unchanged. If the same lead wanted a realistic presenter standing beside the chart, Claude Motion could not supply one, because generating realistic people is outside what it does.